**Q: Our team runs Claude Code behind a Claude apps gateway with spend limits. My status line shows the percentage used, but the dollar amounts are missing. Why?**

The two groups of status line JSON fields have different requirements. Behind a Claude apps gateway, `rate_limits.spend_limit.used_percentage` (how much of your spend limit you have used) and `rate_limits.spend_limit.resets_at` (when its period resets) need Claude Code v2.1.251 or later.

The dollar fields ask for more. `rate_limits.spend_limit.used_usd` is your estimated spend, `rate_limits.spend_limit.limit_usd` is your limit in US dollars, and `rate_limits.spend_limit.period` is the limit's period. They require v2.1.284 or later on both Claude Code and the gateway, so check both versions. These three fields can be absent, so have your script fall back to the percentage.